The minimum cacheable prefix, the shortest prefix that Claude prompt caching will store, has three tiers above 512 tokens.

| Models | Minimum |
|---|---|
| Opus 4.8, Sonnet 5, Sonnet 4.6, Sonnet 4.5, Opus 4.1, Opus 4, Sonnet 4 | 1024 tokens |
| Opus 4.7, Mythos Preview, Haiku 3.5 | 2048 tokens |
| Opus 4.6, Opus 4.5, Haiku 4.5 | 4096 tokens |

On each of these Claude models, a prefix under the listed length isn't cached, regardless of any `cache_control` marker.